Hank is an internal code review agent at ABC Legal, the U.S. legal document delivery company that runs a fleet of Claude Managed Agents. It posts every review to a shared Slack channel, and each entry names the pull request and the counts that came out of it, which keeps the trail of its decisions public and searchable. Hank follows the company's general pattern: agents work under human supervision and report what they did or recommend in Slack, where people respond with thread replies and emoji reactions.